**Giving a slow mod test more time**

A test for a Claude Code mod that needs longer than 5 seconds has to say so, because 5 seconds is the default allowance for a single test. Setting `timeoutMs` in that test replaces the default. Test files are optional in a mod and are recognized by the endings `.test.ts` and `.test.tsx`. The command that runs them under this limit is:

```
claude plugin test
```